**The `ant` CLI and Bedrock's US regional endpoint**

The `ant` CLI sends a message to Claude over Amazon Bedrock's `bedrock-runtime` endpoint with its `messages create` command. In this call, the `us.` prefix in `--model` selects the US regional endpoint (CRIS), and `ANTHROPIC_BEDROCK_REGION` names `us-west-2`, an AWS region that the prefix covers:

```bash
ANTHROPIC_BEDROCK_REGION=us-west-2 ant messages create \
  --model us.anthropic.claude-opus-5-6 \
  --max-tokens 1024 \
  --message '{role: user, content: "Hello, world"}'
```

`--max-tokens` sets the limit at 1024, and `--message` carries a single user turn.